Freelancers come and go in the AWS account of a comic-book lettering tool, and several hold broad administrator-style rights. The founder is deciding whether the bucket for Claude data can live there and how deletions would be traced.

For an Enterprise Frontier Safeguards (EFS) Amazon S3 bucket on Claude Platform, the account itself matters. Anyone in it who can create IAM roles, or who has wide S3 and KMS rights, can read transcripts, review files and file metadata, delete files and cut off Anthropic's access. That is a risk to weigh before sharing the account.

For tracing, turn on CloudTrail data events for the bucket. Each delete that a role makes is recorded, and the event names the role and its source identity. Files removed by lifecycle expiry, such as transcripts reaching `TranscriptsExpiryDays`, do not appear in those events.